**Q: How do you measure whether a Claude pilot is working?**

Define the criteria upfront, then measure against them while champion teams run real workflows with real data. That is Phase 2 ("Pilot") of Anthropic's Claude adoption roadmap for financial firms, where champions are the teams chosen to use the pilot.

Two criteria are named. Time saved is a common one: track the team's cycle time on the pilot job before and after Claude. The other is how often a user keeps Claude's draft without a meaningful rewrite. Taken together, according to Anthropic, these two help a firm assess whether the pilot is working.